A participant who gets through Anthropic's Agent SDK workshop ahead of schedule, or who wants to continue working on it afterward, has a dedicated place to go in the anthropics/agent-sdk-workshop repository. That place holds recipes for growing the repo with components of one's own, such as a new tool or sub-agent for the shared library or a breakout for a personal use case. All of these recipes are gathered in the directory named `extend/`.